**Lecture notes: grouping dimensions in the Usage and Cost Analytics API**

Deriving a Claude API rate means dividing money from `GET /v1/organizations/analytics/cost` by tokens from `GET /v1/organizations/analytics/usage`. The `group_by[]` parameter decides which money meets which tokens. Its dimensions play three roles.

**1. Always on both reads.** `model` and `service_tier` are applied to `/cost` and `/usage` alike.

**2. Added when the price depends on them.** `context_window`, `speed` and `inference_geo` join both reads where prices differ by them. If such a dimension is left out, one row combines tokens that were billed at different prices.

**3. Added on `/cost`.** `token_type` splits an amount by the kind of token it paid for. Its values double as a lookup key, because each is the name of a field in the `/usage` response. A `/usage` row carries its counts in fields such as `uncached_input_tokens`, `cache_read_input_tokens` and `output_tokens`, and the `token_type` on a cost row says which of those fields is the divisor.

```
/cost:   group_by[]=model&group_by[]=service_tier&group_by[]=context_window&group_by[]=token_type
/usage:  group_by[]=model&group_by[]=service_tier&group_by[]=context_window
```

**What correct grouping does not settle**

- *Long context pricing.* Some models have prices that change with prompt length, which the Pricing page calls long context pricing. A rate derived for such a model is compared with the Pricing page before anyone relies on it.
- *Seat-based Claude Enterprise plans.* On these plans `/cost` and `/usage` both reflect usage credits only. Where rates cannot be derived, the account's owner is asked for them.